Audits, reviews, research and jobs where the user emphasizes accuracy or completeness all make an overlooked item expensive. A Claude Managed Agents agent (beta) with dynamic workflows can be told to cover that risk inside its run: "In a run, use one agent per contract. Then have a second agent review every contract, not only the flagged ones, and look for what the first one missed. Anything that fails review is redone and reviewed again." Placed in the system prompt and reworded for the domain, this wording asks the run for a second look.